Approving everything that an idle event is waiting on takes one `user.tool_confirmation` per pending ID, each with `result` set to `allow`. In Claude Managed Agents (beta), this approach suits only a session that meets two conditions: no custom tools, and no self-hosted sandbox. With the Python SDK, inside the tool confirmation handler's event loop, iterate over the idle event's `stop_reason.event_ids` (here `stop.event_ids`):

```python
for event_id in stop.event_ids:
    client.beta.sessions.events.send(
        session.id,
        events=[{
            "type": "user.tool_confirmation",
            "tool_use_id": event_id,
            "result": "allow",
        }],
    )
```

Confirming a subagent call before its own event arrives can produce a 400 error.